**Q: Migration review is tomorrow. What should I search our Claude API codebase for before we switch it to `bedrock-mantle`?**

Start with four things that Claude in Amazon Bedrock does not support on the `bedrock-mantle` endpoint:

1. Calls to the Files API
2. Images or documents supplied as URL sources
3. Agent Skills
4. The MCP connector

The first two are input sources and the last two are agent infrastructure. The Messages API shape matches the Claude API, so these usages can be easy to overlook, but code that depends on them has to change before the move. The four aren't the whole list: server-side tools, programmatic tool calling, server-side fallback and endpoints such as Message Batches are unavailable on `bedrock-mantle` as well.